**File uploads and self-hosted sandbox tools are missing from our Claude traces. Why?**

*Our admin added an OpenTelemetry destination in the Claude Console, and I understood that would capture everything.*

A Console destination turns on API tracing, which covers any client but doesn't record every kind of activity. Three kinds are captured by SDK tracing and not by API tracing alone: client tools that the tool runner executes, tools in a self-hosted sandbox, and other requests made from the SDK, with file uploads as one example. Add SDK tracing by installing the Anthropic SDK and registering a tracer provider in your code; this step needs no permission. With both active, a request's SDK spans and API spans land in the same trace.